Searching the startup log of a laundromat chain's self-hosted Managed Agents server, Rafael finds `the database has not applied`. That explains why the console has no page for reviewing what the machine-support agents did. Risk detection, which reviews sessions and flags high-risk ones, needs its database tables, so the migration has to run again.

Rafael's stack is Docker Compose, which takes two commands in this order:

```
docker compose up -d
docker compose restart cma-server
```

He runs `docker compose up` only in a terminal with no `ANTHROPIC_`, `CMA_`, `SSL_CERT_`, or proxy variables set, using the same `COMPOSE_FILE` value or `-f` options that started the stack.

On Kubernetes, applying the change runs the migration. Any other deployment runs `cma-server migrate` and then restarts the servers.